**Q: Picking claude-opus-5-6 for a Claude Managed Agents agent in Java: syntax and import?**

Wrap the model ID in `BetaManagedAgentsModel.of(...)` and pass it to `.model(...)` on the agent's builder. The class comes from `com.anthropic.models.beta.agents`, the same package as `AgentCreateParams`.

```java
import com.anthropic.models.beta.agents.AgentCreateParams;
import com.anthropic.models.beta.agents.BetaManagedAgentsModel;

AgentCreateParams.builder()
    .name("Coding Assistant")
    .model(BetaManagedAgentsModel.of("claude-opus-5-6"))
```

Finish the builder with the system prompt and tools, then send it to `client.beta().agents().create(...)`. The model is a property of the agent object, alongside its system prompt and tools. A session can override it for that one session only, through the `agent_with_overrides` form of `agent`.